An on-call engineer at a logistics firm is chasing a strange failure. Each of the company's cooperating AI agents looks fine in its own logs, yet the combined answer is wrong, and rerunning the job produces a different result.

Anthropic's guide "Building Effective AI Agents" says observability becomes even more critical in multi-agent systems. Traditional debugging fails because agents make dynamic decisions and are non-deterministic between runs, and with several agents those decisions multiply. The guide calls it essential for tracing to capture agent decision patterns and interaction structures in addition to individual agent behavior, so root causes can be found when coordination fails. Without visibility into how agents communicate, delegate tasks and synthesize results, it says, debugging becomes nearly impossible once emergent behaviors arise from their interactions.